**Q: Before I read any code, can you walk me through how my own audio actually reaches other people in a Zoom Video SDK session on Windows?**

The Zoom plugin in Anthropic's knowledge-work-plugins repository lays out the audio injection flow in five steps in its "Send Raw Audio" example:

1. You start with an audio source, which can be a file, text-to-speech (TTS) output, or generated audio.
2. That audio is put into PCM format, 16-bit at 32000 Hz.
3. `IZoomVideoSDKVirtualAudioMic::onMicInitialize()` runs on your virtual microphone object and receives a sender.
4. Your code passes the PCM data to `IZoomVideoSDKAudioSender::send()`.
5. Participants hear your custom audio.

`IZoomVideoSDKVirtualAudioMic` is the interface your class implements, and `IZoomVideoSDKAudioSender` is the object that carries the buffers into the session.